A user working in bypass permissions mode or **Auto mode** still gets a prompt the first time Claude is about to send a file to an administrator-deployed MCP server in Claude Desktop on 3P. A second prompt comes before the first save of a file offered for download by that server. Once the user has said yes, the permission mode and the policy set for the tool determine any further prompts before calls. These are the file approvals that apply from Claude Desktop 19.56994.0 on.